**How can one rep at Anthropic possibly stay on top of a hundred accounts?**

John Albert, a business development rep at Anthropic, says he works upwards of a hundred accounts at any given time, and he credits a skill that runs overnight as a scheduled task. As described in his August 7, 2026 article, the skill prospects across his entire book and observes the current state of each account, looking at things like who the team is in touch with, how the account uses Claude today, and which signals are relevant. When he opens Claude in the morning, every account has three things waiting: a brief, a score, and an outbound play.